Set Plugin Installation Setting, the Claude Plugins API endpoint at `POST /v1/organizations/plugins/{plugin_id}/installation_settings/{target}`, accepts an Admin API key with the `write:plugins` scope as its credential. With that key, a caller can set or change an organization-owned Plugin's installation setting for the organization or for an RBAC Group. Only Claude Enterprise organizations can use the Plugins API; Claude Platform (Claude Console) organizations and organizations with HIPAA readiness enabled cannot.